**MacOS-MCP: packaging and license**

MacOS-MCP is distributed as a Python package and released under the MIT license. Its Claude marketplace listing puts these points under the key feature "Lightweight and Open Source", describing the package as focused and the setup as minimal. The software itself is an MCP server that lets AI agents interact with the macOS desktop.